A shopper drives across town for a kettle that the website showed as available, and the store manager has to explain that the last one sold that morning. The manager wants to know why the site was wrong.

Anthropic's Code Modernization Playbook says many retailers still operate inventory systems developed decades ago. When point-of-sale systems update inventory only through nightly batch processes, two things become problematic: supporting buy-online-pickup-in-store, and providing the real-time inventory visibility that could prevent unnecessary trips for out-of-stock items. The playbook says Amazon and other digital-native retailers have shaped customer expectations around real-time visibility and channel integration. Customers expect seamless experiences across online, mobile and physical stores, and legacy systems often struggle to meet those expectations.